# Team or Enterprise: how the destination changes a Claude account migration

Personal Claude accounts can move into either a Team or an Enterprise organization on the same email address, but three things differ by plan.

**How you are asked.** Accepting a Team invite brings up a prompt about your personal account; if you put off the choice, a reminder banner stays for about seven days. Joining an Enterprise organization brings no prompt, so you begin on your own at Settings > Account > Close your personal account in the organization account.

**Whether an admin can start it.** Domain claiming exists only on Enterprise. An admin claims all existing personal accounts on the organization's verified domain, and each affected person gets an email and an in-product notification. The deadline is at least 30 days away, and the choice is to bring what can move or to start fresh. Where HIPAA readiness or customer-managed encryption keys (CMEK) are turned on, data can't be brought along: export before the deadline, knowing original uploaded files aren't included, and then start fresh.

**Monthly API credits claimed on Max or Ultra.** For Team, the plan's link to your Console organization ends and new credits stop, and a Team Owner or Primary Owner can claim the team's credits after the Team plan has been active seven days. For Enterprise, new credits also stop and the plan isn't eligible for them, though your existing credits work until they expire.

In a voluntary migration, "Start fresh" behaves the same on both plans. Nothing enters the organization, the personal account closes, and its data is deleted per Anthropic's data retention practices, with no undo. The next step usually offers a download, without original uploaded files.